How a drug's formulation correlates with its effectiveness across multiple studies is the kind of relationship that can stay hidden when information sits in disconnected documents. Researchers can investigate it once the data has been automatically organized in standardized formats, Anthropic's case study says. It credits that organizing to the Claude-powered assistants in Benchling, the R&D platform for biotech.